The Account portal, the area of the Claude for Government web portal that shows a person's own details, usage, and sessions, is the landing place for regular users. A regular user is someone with no administrative role. Such a user arrives in the Account portal immediately after signing in to the web portal and sees no other part of it.